A publishing house's internal dashboard previews each Claude conversation by its first message, but many previews show tagged instructions where a question was expected. The data comes from the Compliance API's remote session endpoints, available to Claude Enterprise organizations.

In Claude Tag and the new projects experience, some text that Anthropic adds for Claude sits between XML-style tags inside a `text` block. Two tags appear:

* `<system-note>` carries a note for Claude, such as how to handle the message or what changed in the session.
* `<session-context nonce="...">` carries instructions and context for the session, such as a project's instructions and memory. The closing tag repeats the `nonce` attribute.

The second tag explains the previews: it usually opens the first `user` message and can be the whole message. A preview builder should handle a first message that contains nothing else.